**Do Anthropic's AWS clients switch auth headers too?**

*We authenticate with `ANTHROPIC_AWS_API_KEY` and have services in several languages. Does the header change in the new SDKs reach us?*

Yes. With the Anthropic SDKs for Claude API version `2026-10-21`, the AWS clients send both their API key option and `ANTHROPIC_AWS_API_KEY` as `Authorization: Bearer <key>` instead of in `X-Api-Key`. The affected clients are:

- Python: `AnthropicAWS`
- TypeScript: `@anthropic-ai/aws-sdk`
- C#: `AwsClientOptions`, in the `Anthropic.Aws` release that depends on v13
- Go: `aws.ClientConfig`
- PHP: `Anthropic\Aws\Client`
- Ruby: `Anthropic::AWSClient`

Java stands apart: `apiKey` on its `AwsBackend` builder went out as a bearer token already, so that header stays as it was.